**Q: How do I write a prompt that lets Claude pick its own approach?**

State the goal, the constraint and what success looks like. Leave the method to Claude, and ask it to explain its approach. The Claude Academy course AI Fluency for Scientists (beta) uses this outcome-style prompt about primary cilia, the antenna-like structures on cells:

```text
I'm planning a focused genetic screen to learn what controls primary cilia formation in human cells. The screen is expensive, so I can only test 15 genes. It will be a success if the genes turn out to matter and at least some of them are new to the field.

Choose the 15 genes however you think best. Give me a table with a one-line reason for each, and tell me how you went about it.
```

The style fits when you can define success and are open to a better method.